Olga's Claude Code mod passes messages between her sessions. She has been testing it with two terminals side by side and wants an automated check for both directions.

A test run with `claude plugin test` needs no session. Stubs, functions registered with `on`, answer in Claude Code's place, and the test's `$` fires events through the mod's hooks. For outgoing messages, the `session.send` stub returns the event's own result, `{ isDelivered: true }`. Inside that stub, `e.to` arrives as a string even when the mod passed `{ sessionId }`, so any check on the recipient compares strings. For incoming messages, she stubs `session.receive` and then fires it:

```typescript
on('session.send', () => ({ isDelivered: true }))
on('session.receive', ($, e) => ({ text: e.text }))

const text = 'build finished'
await $.session.receive({ origin: { kind: 'peer-send-message' }, text })
```

Neither stub wraps its answer in `value`.